A developer who needs to run automation tests, wire up Gameplay Ability System logic, set up a Control Rig or configure Niagara VFX in Unreal Editor can do that work from Claude Code. The same holds for scripting Sequencer animations, building UI widgets, authoring materials, editing blueprints and spawning actors. All of these tasks are listed as capabilities of the Unreal Engine Skills plugin in the claude.com marketplace.